The message that carries a `failed` result for an async tool call on the Claude Messages API sometimes needs another block. If the last response in `messages` has a `tool_use` block with no result, the same message answers it. A common case is a held wait call, a call to the `wait` tool that the application left unanswered while slow work ran. Its recommended answer is `A result arrived.`

```json
[
  {
    "type": "tool_result",
    "tool_use_id": "toolu_02",
    "content": "A result arrived."
  },
  {
    "type": "tool_result",
    "tool_use_id": "toolu_01",
    "content": "Job 12. This tool call was stopped before it finished. Its outcome is unknown.",
    "status": "failed"
  }
]
```